**`description` parameter of Update Service Account (Claude API, beta)**

`description` is an optional body parameter of the Update Service Account endpoint. It takes a string or null, has a maximum length of 2000, and replaces the existing description of the service account (a named non-human identity in an organization). When the parameter is omitted, the description stays unchanged. When it is sent as `null`, the description is cleared and the field is stored as an empty string.

```json
{ "description": "Deploys from CI" }
```